How much gets rebuilt after a teacher requests a change depends on the format of the lesson documents. Word documents are rendered again. On the Docs and canvas path, parts and pages with unchanged content are left alone and only the changed ones are updated. This is the last instruction in Step 5d, the revision rules of Anthropic's `k12-lesson-plan-creation` skill, which defers to each output path's own file for the method.